**On-demand queries and real-time callbacks in the Zoom plugin's `QualityMonitor`: a comparison**

The Windows Meeting SDK service-quality guide in the Zoom plugin for Claude pairs two techniques inside one C++ class, `QualityMonitor`. Both deal in `ConnectionQuality`, an enum of levels that includes `Conn_Quality_Bad` and `Conn_Quality_Excellent`.

**On demand: `CheckQuality()`.** This method runs when the application calls it. It makes four queries about the local user, where `true` asks about media being sent and `false` about media being received, and it logs all four results:

```cpp
ConnectionQuality videoSend = m_meetingService->GetVideoConnQuality(true);
ConnectionQuality videoRecv = m_meetingService->GetVideoConnQuality(false);
ConnectionQuality audioSend = m_meetingService->GetAudioConnQuality(true);
ConnectionQuality audioRecv = m_meetingService->GetAudioConnQuality(false);
```

Here `m_meetingService` is the `IMeetingService*` held by the class. Screen share quality is left out of this check.

**Real time: `onUserNetworkStatusChanged`.** The overridden callback has the parameters `(MeetingComponentType type, ConnectionQuality level, unsigned int userId, bool uplink)` and carries updates for all users, not only the local one. When `level <= Conn_Quality_Bad`, it logs a poor-network-quality alert for the given `userId`. The example remarks that a UI notification could be raised there too.

**What monitoring is used for.** The guide names five use cases:

- User notifications, which tell users that their connection quality has dropped.
- Adaptive quality, which lowers video resolution automatically when quality is poor.
- Debugging, which logs quality metrics for troubleshooting.
- Analytics, which tracks meeting quality metrics for analysis.
- Bot health monitoring, which confirms that a bot has a stable connection before it begins processing.